**A pairing session on Docker Compose: changing the server API key**

Priya was teaching Tom to replace the sample server API key on their self-hosted Claude Managed Agents stack before its upgrade from 0.17.0.

Tom opened his usual terminal, and Priya stopped him. "You have Anthropic variables exported there. Compose hands them to the server, and the server uses them for model calls." He typed:

```bash
unset ANTHROPIC_BASE_URL ANTHROPIC_API_KEY ANTHROPIC_AUTH_TOKEN
export COMPOSE_FILE=docker-compose.yml:docker-compose.egress.yml
```

She explained that a stack with extra Compose files needs all of them listed, including `docker-compose.yml` and any `docker-compose.override.yml`. A custom project name would have gone into `COMPOSE_PROJECT_NAME`, but theirs had none.

After stopping the clients and their own workers, Tom wanted to continue at once. "Look up `CMA_SANDBOX_MAX_IDLE` in the running release's `.env` and wait a minute beyond it," Priya said. "Sandboxes need that time to save their memory store files. By default it comes to 2 minutes." The Kubernetes equivalent, she added, is `sandbox.idleTimeout`, with a default wait of 6 minutes, or 31 on 0.15.0 or earlier.

Tom generated a key with `openssl rand -hex 32` and asked which file takes it. "Both the old and the new `.env`, as `CMA_SERVER__API_KEY`," she answered. On Kubernetes it would be the one value you change in the `cma-server-keys` Secret (`cma-onprem-server` under the earlier names), which also holds the encryption key.

He then went to the running release's Compose directory, which was still the old one and would become the new one after the upgrade. There he saved the logs before the restart could erase them, and restarted the server:

```bash
docker compose logs --no-color > incident.log
docker compose up -d
```

Finally they gave the key to their clients and started the clients and workers again.